One global string collects every fragment in a greeting-card verse generator, so a second reply gets glued onto the end of the first. The generator reads live previews, the incremental text that a Claude Managed Agents stream sends when opened with `event_deltas[]=agent.message`.

The fix is a scratch buffer keyed by `(event_id, index)`. An `event_start` creates an empty entry for the announced `id`. Each `event_delta` appends its `delta.content.text` to `(event_id, delta.index)`, and the running text is rendered. In Python, with events parsed as dictionaries and `render` as the app's own function:

```python
if event["type"] == "event_start":
    previews[event["event"]["id"]] = {}
elif event["type"] == "event_delta":
    entry = previews[event["event_id"]]
    i = event["delta"]["index"]
    entry[i] = entry.get(i, "") + event["delta"]["content"]["text"]
    render(event["event_id"], entry)
```

Each connection gets its own buffer. The contents are never final, since deltas may be shed under load, and the buffered `agent.message` replaces them.